**Q: My chat UI uses streaming input mode in the Python Agent SDK. Can I hide every result that a background task triggered and show only replies to the user?**

You can identify those results, but hiding them all risks losing real answers. `ResultMessage.origin`, which requires Python Agent SDK 0.2.137 or later, gives the origin of the user message that triggered the turn. In streaming input mode it is `None` or `{"kind": "human"}` when your own prompt started the turn, and `origin["kind"]` is `"task-notification"` when a background-task notification did.

Don't suppress a result on `kind` alone. A task-notification turn's result can also hold Claude's answer to a message you sent while that turn was running tools.

```python
def started_by_my_prompt(message):  # message is a ResultMessage
    return message.origin is None or message.origin["kind"] == "human"
```